Redeeming fallback credit on the Claude Messages API (beta `fallback-credit-2026-07-01`) has three requirements: the request is the same one that was refused, it goes to a permitted fallback model, and it is sent within 5 minutes. The token comes from `stop_details.fallback_credit_token` and is passed in the parameter of the same name. In the Python SDK:

```python
token = response.stop_details.fallback_credit_token
retry = client.beta.messages.create(
    model="claude-opus-4-8",
    max_tokens=1024,
    cache_control={"type": "ephemeral"},
    messages=messages,
    fallback_credit_token=token or anthropic.omit,
    betas=["fallback-credit-2026-07-01"],
)
```

The `anthropic.omit` branch covers refusals that have no token.